**Any evidence on Claude Fable 5 for trading analysis?**

There is a customer report. On Anthropic's Claude for financial services page, a customer said Claude Fable 5 "aced our trading-analysis evaluations nearly across the board." It listed four kinds of task from those evaluations: factual lookup, conceptual reasoning, root-cause analysis and expected-value analysis. The customer added, "We haven't seen this kind of performance before." Note the qualifier "nearly," which stops short of claiming a clean sweep. These were the customer's own evaluations, so the result is its claim about Claude Fable 5 on its tests.